**Q: During cleanup after our Claude Opus 5.6 rollout on Microsoft Foundry, can I delete the old `claude-opus-5-5-fast` deployment?**

A: Keep it if any workload still needs fast mode. Microsoft Foundry works differently from setups where the `speed` request field selects fast mode: on Foundry, the deployment sets the speed. For a team migrating from Claude Opus 5.5, the choice comes down to two deployments:

- `claude-opus-5-6` runs Claude Opus 5.6 at standard speed.
- `claude-opus-5-5-fast`, the one you already have, is what you keep for fast mode.

Go through your callers before removing anything. Those that are fine at standard speed can use the `claude-opus-5-6` deployment, and those that need fast mode should stay on `claude-opus-5-5-fast`.